To confirm that a newly set up agent can reach the right information and shares their priorities, a person can simply ask it. In Claude Duet, the proactive agent in research preview, this step comes after connecting tools. One useful question is "Based on my last few weeks of work, what do you think my priorities are?" and another is "What do you know about me and my work?" Mistakes in the reply should be fixed and missing details supplied, because that context is the foundation Claude Duet works from.